Getting a ranked set of leads and getting calendar time blocked for calling them are handled by two different entry points in Anthropic's small-business plugin. An ask that includes blocked time on the calendar routes to `/call-list`, which performs the triage step first and books the time afterward. Questions such as "who should I call first," requests to score, rank or prioritize leads, and questions about the pipeline belong to the skill that `/call-list` runs first, named lead-triage.